**409 on agent update, Claude Managed Agents. Why?**

Check the `version` in your request. On UpdateAgent (`POST /v1/agents/{agent_id}`, beta header `managed-agents-2026-04-01`), `version` is optional, and sending it turns on optimistic concurrency: the update is checked against the version you supply, and a mismatch returns 409. The value must be 1 or higher.

You have two ways forward. To keep the protection, fetch the agent again with `GET /v1/agents/{agent_id}`, review its current configuration, and resend your change with the matching version. If you don't want the check, leave `version` out. The update is then unconditional and the last write wins, which means it goes through even when someone else edited the agent after you read it.